**`anthropic-version` and `anthropic-beta` on Get Claude Code Managed Settings Configuration**

The `anthropic-version` and `anthropic-beta` headers follow different rules on the Claude API endpoint Get Claude Code Managed Settings Configuration (`GET /v1/organizations/claude_code/managed_settings/configuration`). `anthropic-version` is an optional string. `anthropic-beta` is an array of beta values, and it must contain `ce-claude-code-managed-settings-2026-10-06`; without that value the request returns `404`. The endpoint is in beta as part of the Claude Code Managed Settings API, which is available to Claude Enterprise organizations only.